**Q: I quit Claude Desktop in the middle of a long remote task over SSH. What do I get when I open the session again?**

One of two outcomes, unless Claude Desktop refuses to start the session. It may rejoin the Claude Code engine on the host, in which case a running turn (Claude's work until it finishes responding) goes on.

If it can't rejoin, for example after some app updates or a change to your managed configuration, it replaces the engine: it ends the old one and starts a fresh one from the transcript on the host. After a replacement, a turn that had already finished is shown in full, while a turn that was still running is cut short.